A game developer thinks best out loud. When she is untangling a bug in her physics code, she would rather talk the problem through than type long paragraphs describing it, and she wonders whether her coding tool lets her do that with Claude.

Claude Code does: she can have a voice conversation with Claude in Claude Code on web and desktop. The Claude changelog lists the feature as in beta on the Pro, Max, Ultra, and Team plans. Two things decide whether it fits her setup. The first is where she works, since the announcement names Claude Code on web and on desktop. The second is her plan, which needs to be one of those four. On Pro with the desktop version, for example, she meets both conditions and can discuss the bug by speaking.